**Q: We hold a lot of different tokens, and I'm worried the TRES gaps dashboard will be one endless list. How is it organized, and can I narrow it down?**

The tres-recon-gaps skill in the TRES Finance plugin for Claude Code groups gaps by asset into collapsible sections. Those sections are sorted by absolute net fiat gap in descending order, so the asset with the largest net difference in fiat terms comes first whether that difference is positive or negative.

For narrowing the view, the dashboard has a toolbar with search, a direction filter and a platform filter. If you limited your request to certain assets, the toolbar also carries a visible badge saying so, for example `Filtered: ETH, USDC`.